Late in the evening, a workshop instructor preparing a hands-on session watches the deployment command exit with an error. She is using the AWS CDK stack from anthropics/riv2025-long-horizon-coding-agent-demo, the archived AWS re:Invent 2025 demo, and its infrastructure README lists four checks for a failing `cdk deploy`.

```bash
cdk bootstrap
aws sts get-caller-identity
cdk --version
rm -rf cdk.out
cdk synth
```

`cdk bootstrap` checks the one-time CDK setup. `aws sts get-caller-identity` verifies her AWS credentials. `cdk --version` should report 2.115.0 or later. The final pair clears the CDK cache by removing the `cdk.out` directory and then synthesizes the CloudFormation template again. Because the repository is archived, issues filed there will not be reviewed, so these checks are ones she works through herself.